Information about a file can be fetched apart from the file itself in Anthropic's Compliance API. For a file referenced in chat messages, two sibling paths split the work:

```http
GET /v1/compliance/apps/chats/files/{claude_file_id}
GET /v1/compliance/apps/chats/files/{claude_file_id}/content
```

The second path, ending in `/content`, is where the bytes are downloaded. The first returns metadata and transfers none of the file's content, and it is named Get file metadata.